# Personal connectors: Claude Tag's second route out of Slack

Claude Tag is the Claude app that works in Slack channels. Besides the connectors an admin sets up for it, members may have claude.ai connectors of their own, such as email or calendar. These personal connectors form a separate path to tools outside Slack. That path matters to a healthcare organization, because Claude Tag falls outside Anthropic's Business Associate Agreement and protected health information (PHI) must stay out of everything Claude can read.

Personal connectors come into play in two places. The first is a one-to-one direct message. When the sender has connected a Claude account, Claude works on that member's own account and can use the member's connectors. A healthcare organization closes this route by keeping the **Allow direct messages** toggle off, a toggle that only an Owner can change.

The second place is a channel, where Claude can use a member's own connectors for that member's requests once the member allows it. No organization setting switches off personal connectors in channels altogether. Three controls apply instead:

1. **Blocking.** A connector that the organization restricts on the **Connectors** admin page (`claude.ai/admin-settings/connectors`) remains restricted when Claude uses a member's connectors in a channel. This blocks it for everyone.
2. **Human review.** On the Enterprise plan, open `claude.ai/admin-settings/claude-tag`, select the **Personal connectors** tab under **Claude's access**, and turn on **Require human review of every message that uses personal connectors**. A member then reviews each result before it posts to the channel.
3. **Policy.** Whatever claude.ai connectors members still have belong on the organization's list of tools that must stay PHI-free.